**Lead Maintainer in the MCP project**

Lead Maintainer is the founding role of the Model Context Protocol (MCP) project. It is held for life, and no advancement path leads into it: only founders and their successors hold it. A Lead Maintainer has every duty and privilege of a Core Maintainer, MCP's project-wide technical leadership role, and three further powers: veto, the appointment and removal of Core Maintainers, and acting alone.